Webhook event types in Claude Managed Agents form a set that is separate from the types on the session event stream (beta), and some names differ between the two. The idle status is one such case: webhooks use `session.status_idled`, ending in "d", while the stream uses `session.status_idle`. A webhook handler should match against the webhook names.